HTTP 401 on a customer-owned storage request to the Claude Platform Admin API is your cue to get a new access token. The token used for these Enterprise Frontier Safeguards (beta) requests has the `org:admin` scope and is short-lived. The remedy is identical for cURL, the `ant` CLI and the Anthropic SDKs: obtain a fresh `org:admin` token from an account with the admin role and put it in `ANTHROPIC_AUTH_TOKEN`. This holds for every request in a Google Cloud Storage bucket setup.